**Should we watch `review-responses/` for an acknowledgment?**

*Q: I assumed Anthropic would mark our response file somehow once it had been read, so I've been refreshing that folder. Am I looking in the wrong spot?*

Yes, look under `review-cases/` instead. With Enterprise Frontier Safeguards (beta), your Case bucket holds one JSON Safety Case file for each set of messages that Anthropic asks you to investigate. After reading a valid response, Anthropic rewrites that Safety Case file and sets `status.type` to `closed`.

Read `status.reason` in the same file too, since `status.reason.type` equal to `responded` is what confirms receipt. In a Google Cloud Storage bucket set up with the Terraform file from the Claude Console, each path begins with a folder named after your Anthropic organization ID.